Connecting to remote MCP servers directly from Claude's Messages API has been supported since a beta release on May 22, 2025. The launch described the target as remote servers and the entry point as the Messages API itself. Developers looking for this capability on the Claude Platform will find it under the name MCP connector, which shipped on the launch day of Claude Opus 4 and Claude Sonnet 4.